# Support thread: "My Claude in Chrome conversation isn't in the local list"

**Developer:** I'm listing Compliance API local sessions for our Claude Enterprise organization and looking for `product_surface` equal to `claude_in_chrome`. A conversation I had in the browser isn't there. Is the endpoint broken?

**Support engineer:** Not necessarily. That value marks local sessions from Claude in Chrome's classic side panel and scheduled shortcuts. A Claude in Chrome conversation can be any of three things: a local session, a remote session, or a chat. Yours may be one of the other two.

**Developer:** Suppose it really was a side panel session on my machine.

**Support engineer:** Then two organizational conditions are worth checking. With HIPAA readiness enabled, the local session endpoints return only Cowork and Claude Code, so local Chrome sessions are left out. In those organizations, captured session content is stored for 30 days. The other condition is zero data retention (ZDR). A local session with ZDR in effect is omitted from lists.

**Developer:** Could I fetch a ZDR session directly instead of listing it?

**Support engineer:** No. The retrieve endpoint returns 404 for it, and so does the messages endpoint.

**Developer:** How mature is Chrome coverage compared with other products?

**Support engineer:** It is in beta. So is coverage of the Claude Science desktop app (`claude_science`), Claude Tag (`claude_tag`), the new projects experience (`claude_projects`), and the Google add-ins (`office_agents/google_docs`, `office_agents/google_sheets`, `office_agents/google_slides`). Stable coverage applies to Cowork, both local and remote, to Claude Code, and to Claude for Microsoft 365.